**Limits of the `sensitivityLabels` list**

`sensitivityLabels`, the list of Microsoft Purview labels that the local Microsoft 365 connector in Claude Desktop blocks, holds up to 48 labels. When an entry has the list, its `tenantId` must be your tenant's GUID, and the values `common`, `organizations`, and `consumers` aren't accepted. A list covers only the `managedMcpServers` entry that contains it, so an organization with several local Microsoft 365 entries adds the list to each one.